The agent behind an accounting package's onboarding chat needs two kinds of tools: the built-in toolset and a custom tool that searches the product's manuals. Its developer is unsure how to express a list of two items on one command line.

The Anthropic CLI, `ant`, builds arrays from repeatable flags. Each `--tool`, `--event` or `--message` appends one element, so two `--tool` flags produce a two-element array:

```sh
ant beta:agents create \
  --name "Onboarding Agent" \
  --model '{id: claude-opus-5-6}' \
  --tool '{type: agent_toolset_20260401, default_config: {permission_policy: {type: auto}}, configs: [{name: web_fetch, enabled: false}, {name: web_search, enabled: false}]}' \
  --tool '{type: custom, name: search_docs, description: Search the docs, input_schema: {type: object, properties: {query: {type: string}}}}'
```

The first flag adds the built-in `agent_toolset_20260401`, with both web tools off because this agent doesn't need the web. The second defines `search_docs` with a description and an input schema. Appending happens only among flags: if a stdin body also holds the array, the flags replace it. Agents are a beta resource.